An engineer building a coding agent on the Claude API has tested several combinations of model and effort level, one eval pass each. The scores cluster within a few points of each other, and she wonders whether the runs told her anything.

They did, though the useful part is the telemetry. From one eval run of a Claude model × effort cell (one model at one effort setting), three per-case measurements can be trusted: realized thinking tokens, output tokens and tool rounds. Small score differences cannot be trusted, because a single pass can shift by several points from sampling alone.

For her agent, the practical step is to log those three numbers for every case and compare them across cells. The score from each pass still serves as pass/fail evidence against her quality floor, and she should avoid ordering the cells by it.